**No sign-in switch for a server added in the console**

A Microsoft 365 administrator moves his company's tool list for Claude for Excel and Outlook, deployed on Amazon Bedrock, into the Enterprise Admin Console. In the old `mcp_servers` JSON he controlled OAuth sign-in with the `discover` field, and he can't find its counterpart.

A remote MCP server that the Claude Office add-ins receive from the Enterprise Admin Console has no `discover` field. Its behavior follows from how it is configured:

- **No headers:** the add-in always offers a sign-in.
- **Headers and no OAuth setting:** the add-in connects to the server as soon as it loads.

His key-protected server has headers and no OAuth setting, so it connects at load. His open documentation server has no headers and would always offer a sign-in from the console. That server fits `mcp_servers`, where `"discover": false` suppresses the prompt.